Each tool of the merchant agent in anthropics/commerce-agents, the Claude-based agent for back-office staff, gets one handler over the shared frame. The class providing those handlers is subclassed, and it is passed on under the name `executor_class`. It lives beside `build_memory` in `executor.py` of the `merchant_agent` package, whose tests are run with `pytest merchant-agent/core/tests`. The class is called `MerchantToolExecutor`.